In the work plan for bringing a .NET service to a new Claude API version, one line item is a dependency bump, and it is a major one. The official C# client changes API versions when its major version changes, so a newer release within the service's existing, older major line will not do. If the target is `2026-10-21`, the upgrade to schedule is the Anthropic C# SDK (NuGet package `Anthropic`) at version 13.0.0, the first release that uses it.